**CREparser Deal Review: an overview**

CREparser Deal Review is a connector that can be added to Claude from the Claude marketplace on claude.com. Its listing sums it up in one line: "Cited reviews of rent rolls, T12s, OMs, loans and leases." Those five kinds of document sit behind a commercial real estate deal, and reading them is the connector's job.

The first two are rent rolls and T12s, the latter being a property's operating statements. CREparser Deal Review accepts both in PDF, Excel or CSV form. OM stands for offering memorandum. Loan agreements and leases complete the set.

The word "cited" describes how results are presented. According to the marketplace listing, every figure links back to where it came from, either a highlighted passage in a document or the particular spreadsheet cells. A number drawn from a lease therefore points to the passage in the lease, and a number drawn from an Excel rent roll points to its cells.

The person doing the review makes the call on each item, approving it or flagging it. After that step, the work can be exported in one of three forms: a PDF report, a spreadsheet, or the highlighted source document itself.